After his first sync, a solo developer of a chess-coaching site notices an unfamiliar JSON file in `git status`. It looks like generated clutter, and he is about to add it to `.gitignore`.

The file is `claude-lock.json`, and it belongs in the commit. `ant apply`, the Anthropic CLI command that syncs Claude Managed Agents resources from files (`ant` 2.18.0 or later), records each resource's ID there. Later runs use it to update the same agents and environments instead of creating duplicates.

Location matters too. The first run writes `claude-lock.json` in the directory where the command is run, so he should run it from the repo root:

```sh
# from the repo root
ant apply agents/coach.md environments/cloud.yaml
git add claude-lock.json
```

Afterward, a bare `ant apply` reconciles every file that the lock file already tracks.